**The trailing sentence of 500 and repeated 529 messages**

The trailing sentence of Claude Code's `API Error: 500 Internal server error` and `API Error: Repeated 529 Overloaded errors` messages names where to check service health, and it varies by provider:

* On the Anthropic API, it points to status.claude.com.
* On Amazon Bedrock, Google Cloud's Agent Platform and Microsoft Foundry, it names that provider's service status.
* With a custom `ANTHROPIC_BASE_URL`, it names the gateway host.